An SDK constant for Claude Sonnet 5.6 comes with the latest version of your SDK, so update the SDK to get it. Software that sits between your code and the API needs attention as well. A framework or gateway that adapts requests according to the model ID should be on a release that recognizes `claude-sonnet-5-6`. An older release might send settings that Claude Sonnet 5.6 rejects.